The `type` field on six kinds of Claude Tag API object might gain new values at any time: a guest policy, a reply mode, a setting's source, a Bundle target, a credential's authentication, and a domain entry's action. Client code should treat a value it doesn't recognize as a plain string and carry on without failing. The API manages Claude Tag in Slack, is in beta, and is limited to Claude Enterprise organizations.